An operations director asks Claude for the morning numbers at her desk, then checks the plant's shared dashboard and finds it unchanged.

Run alone, the `daily-production-report` skill in Claude for Manufacturing does not publish. It never creates or updates the Operations Command Center dashboard, and it never writes a day record, the stored history of a production day. Only another skill in the plugin, `morning-plant-pulse`, does those things.

Her standalone run returns its page in the conversation and ends with the placement line, *"save it over yesterday's,"* and Claude never says the dashboard was updated. The page is hers to place. The skill gives its reason in one sentence: "Two dashboards showing the same numbers is how a meeting ends up arguing about which is right."